**My agent's system prompt says "After every 3 tool calls, summarize progress." I'm moving to Claude Opus 4.8. Keep that line?**

Try removing it. Claude Opus 4.8 gives users more regular, higher-quality updates over the course of long agentic traces, meaning extended runs in which the model works through many steps and tool calls. Scaffolding like your "every 3 tool calls" rule exists to force interim status messages, and Claude Opus 4.8 reports progress more regularly without being made to. Run your agent with the rule taken out and read the updates that users would see. If their length or contents don't suit your product, describe the updates you want in the prompt and include examples.